The prefix check in the Claude API produces an error saying that a block is bound to a different conversation. It should not be confused with the 400 `invalid_request_error` stating that `thinking` or `redacted_thinking` blocks in the latest assistant message cannot be modified, which is a separate failure. Setting `prefix_mismatch_behavior` might not clear that modified-block error, which can occur when thinking blocks in the request differ from what the API returned.